A generalist investor tells an analyst that he read her whole draft on an industrial supplier and still cannot say what the firm sells. She needs an introduction that a newcomer can follow.

The Equity Research Initiation Report Template, in the initiating-coverage skill of Anthropic's anthropics/financial-services repository, labels pages 8-19 "Company 101" and starts them with a one-page Company Description. Its overview is 3-4 paragraphs covering five things: what the company does in plain English, how it makes money, who its customers are, its geographic presence, and scale/size metrics.

The same page carries a business model diagram or visual showing how the company creates value. For her supplier, the analyst would put the plain-English account of the business first, work through the other four points within the 3-4 paragraphs, and insert the diagram after the overview.